A total of 1,370 engineers gained access to a coding assistant that ran on their machines right away, with no setup required of them. That figure comes from Anthropic's customer case study of Stripe, the payments infrastructure company, which describes a company-wide, zero-configuration enterprise rollout. The tool deployed in this way was Claude Code.